**Elicitation in the Model Context Protocol**

Some tools on an MCP (Model Context Protocol) server need an answer from the user before they can finish. Elicitation covers this case. Partway through a tool call, the server pauses and requests structured input. The client, meaning the host application the user is working in, draws a native form with no iframe and no HTML. Once the user fills it in, the server continues.

The exchange ends in one of three actions:

| Action | What the user did | Carries `content`? |
|---|---|---|
| `accept` | Submitted the form | Yes, validated against the schema |
| `decline` | Explicitly said no | No |
| `cancel` | Dismissed the form by pressing escape or clicking away | No |

Only an `accept` therefore gives the server data to work with.

Anthropic's `mcp-server-dev` plugin contains a skill named `build-mcp-server`, and its elicitation reference calls this mechanism "the right answer for simple input." By simple input it means confirm dialogs, enum pickers (a choice from a fixed set of options) and short flat forms. The alternative is a widget, an interactive UI component rendered inline in chat and built with the sibling `build-mcp-app` skill. The reference prefers elicitation for simple cases because it is simpler than a widget, native to the spec, and works in any compliant host.

One kind of input is excluded. The MCP spec requires that servers must not request passwords, API keys or tokens through elicitation. The skill sends those secrets through OAuth or, for an MCPB bundle (a local stdio server packaged with its runtime), through `user_config` with `sensitive: true`, and never through a runtime form.